**"Staying in one geography must be cheaper, right?"**

*A developer estimating a Bedrock budget asks:* My guess is that pinning Claude to a single geography on Amazon Bedrock costs less than letting requests roam worldwide. Can I save money with a `us.` model ID?

It works the other way around. Global endpoints on `bedrock-runtime`, the ones selected with the `global.` prefix, come with no pricing premium. Regional (CRIS) endpoints, selected with prefixes like `us.`, `au.` or `jp.`, are priced 10 percent above global endpoints. That surcharge has a defined scope: it covers Claude 4.5 and later models outside AWS GovCloud. So `us.anthropic.claude-opus-4-6-v1` outside GovCloud costs 10 percent more than `global.anthropic.claude-opus-4-6-v1`. What the regional endpoint gives you is guaranteed routing through specific geographic regions.